Nadia is covering for Ben, a release manager who is away for ten days. Before leaving, Ben asked Claude Tag (Claude in Slack) to pause the scheduled posts in his own channel. By Wednesday Nadia finds she needs the Friday digest of what closed and what is still open, and she would rather not interrupt Ben's leave.

She doesn't have to. Anyone in a Claude Tag channel can list, edit, or disable that channel's standing work, the routines that post on a schedule. Control isn't limited to the person who set them up or paused them. As a member of Ben's channel, Nadia can have Claude list the standing work and turn the Friday digest back on early because the coverage needs it.